**Q: If I choose `Channel only` for guests, Claude Tag answers with no tools at all, so there's nothing to review first, correct?**

That's mistaken. With `How should Claude work in channels with guests` set to `Channel only`, Claude Tag (Claude in Slack, on Team and Enterprise plans) still uses the channel's own instructions and connections, plus any access bundle (a package of connections, repositories and instructions) attached directly to the channel. Those are in use while guests are present, so check the channel's bundles before opening it to guests. What it loses is everything inherited from the workspace or organization, along with memory and skills, and it runs in the standard environment instead of the scope's own. `Channel only` takes effect only on scopes whose `Claude Tag version` is `New`.